**Q: Does `Parsed()` in the C# SDK still reparse the structured output text? And what else was in 13.17.0?**

The `Parsed()` helper was changed in version 13.17.0 of the Anthropic C# SDK, released on 2026-12-03, to parse structured output text just once. That release also sped up deserialization of large responses and cut the memory and time spent building requests.

On the API side, 13.17.0 had two additions. One was an analytics list of projects in the new projects experience, which was added as a beta feature. The other was the `organization_url_fetch_disabled` error code.